After updating a dependency, Marek notices that his Python agent behaves differently than it did last week. He wants to see what changed in the Claude Agent SDK and, if it turns out to be a defect, tell the people who maintain it. His coworker on the TypeScript side has the same question.

Each language has its own GitHub repository, holding both the changelog (SDK updates, bug fixes, and new features) and the issue tracker for bug reports.

| SDK | Repository |
| - | - |
| Python | `anthropics/claude-agent-sdk-python` |
| TypeScript | `anthropics/claude-agent-sdk-typescript` |

Marek opens `CHANGELOG.md` in the Python repository and, if needed, files a report at https://github.com/anthropics/claude-agent-sdk-python/issues. His coworker reads `CHANGELOG.md` in the TypeScript repository and reports problems at https://github.com/anthropics/claude-agent-sdk-typescript/issues.